Sending an event to an existing session on Claude Platform on AWS (`POST /v1/sessions/{id}/events`) is not stopped by an IAM deny on `aws-external-anthropic:Create*`. Likewise, `DELETE /v1/sessions/{id}/resources/{id}` passes a deny on `Delete*`, and `POST /v1/sessions/{id}/threads/{id}/archive` passes a deny on `Archive*`. Along with `POST /v1/sessions/{id}`, `POST /v1/sessions/{id}/resources` and `POST /v1/sessions/{id}/resources/{id}`, these make six routes authorized by one IAM action, and that action is `UpdateSession`.